**Q: Rillet plugin for Claude: which tools create records?**

The Rillet plugin, which connects Claude to a Rillet general ledger, shows these creation tools in its Claude marketplace listing:

- `create_a_bill`
- `create_a_bill_payment`
- `create_a_contract`
- `create_a_credit_memo`
- `create_a_customer`
- `create_a_product`
- `create_a_vendor`
- `create_a_vendor_credit`
- `create_an_invoice`
- `create_an_invoice_payment`
- `create_field`
- `create_field_value`

By their names, these tools cover bills and bill payments, invoices and invoice payments, contracts, credit memos, customers, products, vendors, vendor credits, fields and field values. The naming is slightly uneven. Most use `create_a_`, the two invoice tools use `create_an_`, and the two field tools, `create_field` and `create_field_value`, have no article at all.